Sisense MCP renders its charts and dashboards as live Sisense visualizations inside the Claude conversation. They are drawn by the same engine that powers an organization's Sisense dashboards, so users can explore them instead of looking at a static image. Rendering depends on an admin having added `https://*.claudemcpcontent.com` to Sisense's CORS allowed origins; otherwise users get text only.